Requiring a bucket that hasn't been added, or a key that hasn't been registered, leaves everyone unable to create a workspace that keeps Sealed Safety Data (encrypted prompts, responses and model reasoning). Add or register the resource first to avoid that under Enterprise Frontier Safeguards, in beta on Claude Platform. With the bucket or key in place, the organization can insist on customer-owned storage or a customer-managed key, or point to one particular bucket or key, through **Policy for new workspaces**.